# Code review: OAuth discovery metadata for a Claude connector

**Change under review:** An MCP server at `mcp.example.com` is being prepared as a connector for Claude (claude.ai and the desktop app). Its OAuth authorization server runs on a separate host, `auth.example.com`. The connector has no pre-registered client credentials.

**Comment 1: well-known endpoints.** `/.well-known/oauth-protected-resource` returns `200` with valid JSON, which Claude's discovery requires. The change also adds a task to serve both `/.well-known/oauth-authorization-server` and `/.well-known/openid-configuration`. One of those two is enough, provided that it returns `200` with valid JSON.

**Comment 2: no way to register a client.** The authorization server metadata offers neither supported mechanism. Include a `registration_endpoint` for Dynamic Client Registration (DCR), or advertise `"client_id_metadata_document_supported": true` for Client ID Metadata Documents (CIMD). Leaving out both is acceptable only for a connector that uses pre-registered credentials.

**Comment 3: code challenge method missing.** The same metadata should advertise `S256`. This excerpt fixes comments 2 and 3 by taking the CIMD route:

```json
{
  "client_id_metadata_document_supported": true,
  "code_challenge_methods_supported": ["S256"]
}
```

**Comment 4: the two hosts are not linked.** Because the authorization server and the MCP server live on different hosts, the `authorization_servers` field in the protected resource metadata has to point at `auth.example.com`. Two more conditions apply to that host. It must be reachable from Anthropic's egress range, the IP addresses that Anthropic publishes for its outbound traffic, and it must answer `/.well-known/openid-configuration` or `/.well-known/oauth-authorization-server`.

**Verdict:** Changes requested on comments 2, 3 and 4.